Kenji is building a Go coding assistant for a university lab. It should edit files, run code and pull in web pages. He copied tool identifiers from a teammate's project, but his older client library doesn't recognize some of them.

Each of these tools has a date in its name, and the Anthropic Go SDK (anthropic-sdk-go) added them in specific releases:

- `text_editor_20250429`: version 1.3.0 (2025-06-03)
- `text_editor_20250728`: version 1.7.0 (2025-08-05)
- `code-execution-2025-08-26`: version 1.10.0 (2025-09-02)
- `web_fetch_20250910`: version 1.12.0 (2025-09-10)

Kenji's pin is 1.6.0, which is why only `text_editor_20250429` has support. Moving to 1.7.0 would add the newer text editor tool, and 1.10.0 would add that code execution version. Fetching web pages with `web_fetch_20250910` takes 1.12.0, so that is the release he picks to get all four.